CMEK (customer-managed encryption key) attachment can enable Access Transparency, the record of Anthropic personnel viewing covered content. The first matching case sets the scope:

1. The organization that carries customers' traffic when offering them Enterprise Frontier Safeguards: one workspace at a time, not organization-wide.
2. Claude Platform, Claude Platform on AWS, or Claude Models on Google Cloud (Anthropic managed): only the workspace that the key is attached to.
3. Claude Enterprise: the whole organization, excluding content in claude.ai.